**Q: We've tuned caching, effort, model choice and the agent loop. So any remaining slowness must be a setting we missed?**

Not necessarily. Claude latency also depends on factors that none of the API levers in the Claude Cookbook on latency optimization can change. Traffic load, time of day and rate limits all play a part, as do your own network and client. The route matters too: latency depends on whether you call the Claude API directly or through a cloud platform, and on which region you use. Keep those variables in mind when comparing measurements, because they can affect the results alongside whichever setting you were testing.